**Product dimension on `/artifacts` and `/apps/chat/projects`**

`/artifacts` and `/apps/chat/projects` are organization analytics endpoints of the Claude API that treat the `product` dimension differently. On `/artifacts`, only `chat`, `claude_code`, `cowork` and `chat_cowork_unified` (Chat and Cowork unified) occur, because those are the surfaces that create artifacts. `/apps/chat/projects` does not support the product dimension at all: a `product` entry in `group_by[]` or `filter[]` there is rejected.